**Pass/fail feels too blunt for judging something like a UI's look. Does cwc-long-running-agents include anything for subjective quality?**

It doesn't ship one. The anthropics/cwc-long-running-agents README describes a rubric for subjective work as a fourth core piece, alongside the default-FAIL contract, the fresh-context evaluator and the agent-maintained handoff, and leaves it out because a rubric is project-specific.

You add it to the evaluator, the subagent that grades the build. The README's "Grading rubrics" pattern suggests giving it scoring principles (functionality, design, craft, originality) with few-shot examples instead of binary pass/fail. As references it points to the `frontend-design` plugin and to "Frontend design: making subjective quality gradable" in Anthropic's article Harness Design for Long-Running Application Development.